Ketryx MCP, as its listing in the Claude marketplace on claude.com describes it, gives a user's AI tools direct access to that user's unified compliance data. The listing says the result is that a person can ask a compliance question and receive instant, auditable answers that span their entire toolchain. Both the speed and the auditability of the answers are claims made by the listing itself.